Thirty parallel workers at a fitness-club franchise are updating Claude's Slack configuration for 200 gyms. About a third of the way through, writes start failing with `429 Too Many Requests`, although lookups still work.

Writes and lookups draw on different budgets in the Claude Tag API, which is in beta and available only to Claude Enterprise organizations. A change is any `POST` or `DELETE` request. Each organization may send a burst of 60 changes, after which the change budget refills at 1 per second. A change over the limit gets the `429`.

More workers won't speed the job up. Starting from a full budget, 200 changes take roughly 140 seconds: 60 at once and the other 140 at one per second. A single queue that releases one change per second fits the refill rate, and after a `429` it pauses for the seconds given in `retry-after` before resending.